A 400 error appeared in a wedding-planning assistant right after a developer added one line meant to reuse the growing chat history. The request already tagged the vendor list, the budget rules, the style guide and the guest notes for reuse, one tag each.

Those four tags are explicit cache breakpoints, `cache_control` fields on individual content blocks. The new line is automatic caching, a top-level `cache_control` field. Claude's prompt caching lets the two work together, but a Messages API request has 4 breakpoint slots and the automatic breakpoint takes one of them. With 4 block-level breakpoints already present, no slot remains, so the API returns the 400 error.

Dropping one block-level marker leaves three explicit breakpoints and frees the fourth slot for the conversation. The combination isn't possible on Amazon Bedrock (`bedrock-runtime`), which doesn't offer automatic caching.